**The `anthropic-workspace-id` header on Claude Platform on AWS**

`anthropic-workspace-id` is a request header that identifies the workspace in Anthropic's Claude Platform on AWS example of Send Events, the beta Claude Managed Agents endpoint for posting events to a session. The endpoint defines the header as an optional string. In the curl call, its value comes from the environment variable `ANTHROPIC_AWS_WORKSPACE_ID`:

```bash
-H "anthropic-workspace-id: $ANTHROPIC_AWS_WORKSPACE_ID"
```